**Three emails, or a plain draft labelled un-voiced**

Three emails that a business owner was happy with are what Claude asks for when it has no record yet of how that owner writes. Should the owner decline, or have none handy, the fallback is plain writing along with a statement that the draft is un-voiced; making up a personality is ruled out. The request for emails follows the "When there is no sample" instruction in `voice-profile.md` and applies while that shared file contains no profile. Both steps are set out in the gotchas file of ticket-deflector, the customer-reply skill in Anthropic's small-business plugin.